**Installed packages are there on day 10 but not on day 40**

Resume a Claude Managed Agents (beta) session ten days after its sandbox was created, and the packages and files from earlier turns are in place. Resume it on day forty, and the agent gets a fresh sandbox, with no way to restore what was there before. The cutoff between these outcomes is 30 days after sandbox creation. What carries the filesystem through the shorter gap is the sandbox checkpoint, which the platform makes when the session goes idle.